To change which products an agency's Claude Desktop users see, adjust their tools, connectors, and plugins, set network and folder limits, display a banner message, or control telemetry, updates, and restarts, an administrator works in the Claude for Government portal. Those settings reach the app in the configuration it downloads for each user. Model choice has its own origin: what decides the models a Claude for Government user can select is the user's seat tier.